# Two MCP errors whose meaning depends on your Claude Code version

Two Claude Code messages about MCP servers had an extra cause in earlier versions, so the version you run affects how you read them.

**Missing permission prompt tool (changed in v2.1.206).**

```text
Error: MCP tool mcp__permissions__approve (passed via --permission-prompt-tool) not found. Available MCP tools: none
```

A non-interactive run shows this when the tool given to `--permission-prompt-tool` wasn't connected at the run's first permission decision. Either the server never connected, or no connected server offers a tool by that name. The trailing list names the MCP tools that were connected, which here is `none`.

Before v2.1.206, startup didn't wait for the server to finish connecting, so a slow but healthy server caused the error too. Claude Code now waits before the first prompt for up to 30 seconds, the per-server connection timeout set by `MCP_TIMEOUT`. Raise that value for a server that takes longer to start.

**No port for the OAuth callback (changed in v2.1.268).**

```text
No available ports for OAuth redirect
```

Claude Code needs a local listener to receive the callback from an OAuth sign-in to a remote MCP server. This message says it couldn't bind a port on `127.0.0.1`, for example because security software or a sandbox policy denies local listeners. Allow Claude Code to bind a local port, then sign in again, for instance by selecting the server in `/mcp`.

Before v2.1.268, Claude Code didn't fall back to an operating-system-assigned port. The error therefore also appeared when only the ports it picked for itself were unavailable, which can happen on Windows hosts where Hyper-V reserves ranges covering those ports.